**Q: My understanding is that the breaking-change check in the Anthropic C# SDK's CI won't notice if I change a public helper's signature. Is that so?**

That is correct. The CI script `./scripts/detect-breaking-changes` compiles the generated `Services` and `Models` tests from `main` against your branch, so it sees only the generated API surface. A break in hand-written public API, meaning helpers, adapters, credentials or platform clients, has to be called out by the PR's author. A failure of this job also isn't always yours: if it fails the same way on the base branch without your changes, it is pre-existing drift awaiting release rather than something the PR did.